Safety review and incident response are the only grounds on which an Anthropic employee views the covered content of an organization using Access Transparency on Claude Platform. Access Transparency gives the organization an audit record of such views through the Compliance API. The permitted grounds are not left informal: Anthropic publishes them, and no human access takes place outside what has been published. Each published ground is identified by a reason code.